**Q: Our standard template adds both `aws:SourceAccount` and `aws:SourceArn` to every service principal statement in a KMS key policy. I assumed having both couldn't hurt. Does it matter for Claude Platform on AWS?**

It does. An `aws:SourceAccount` condition in the key policy makes attaching a customer-managed encryption key (CMEK) fail on Claude Platform on AWS. Anthropic's calls to your key send only the source ARN, so a condition on the source account can't be met.

Take `aws:SourceAccount` out of both service principal statements. Leave `aws:SourceArn` where it is, because that condition should stay in the policy. Claude Platform on AWS has no **Verify** step, so you find out whether the edit worked by attaching the key to the workspace again.